# Worked Example: One Story Prompt for Claude, Rewritten Two Ways

The starting prompt for Claude is a single sentence:

```
Write a short story about a character who discovers a hidden talent.
```

With so little direction, the reply could run to 200 words or to 2,000, could feature a lone protagonist or five characters, and could take almost any shape. The two rewrites below, based on an exercise in Claude Academy's Claude with Amazon Bedrock course, constrain it differently.

## Rewrite A: quality guidelines

Quality guidelines name attributes that the finished text must have.

```
Write a short story about a character who discovers a hidden talent.

Guidelines:
1. Keep under 1,000 words
2. Include a clear action that reveals the character's talent
3. Include at least one supporting character
```

Each line controls a different kind of attribute. The first is a length constraint, the second is a structural requirement, and the third is a content specification.

## Rewrite B: process steps

Process steps are an ordered set of actions for Claude to carry out, and they make it think through the problem systematically.

```
Write a short story about a character who discovers a hidden talent.

Steps:
1. Brainstorm 3 talents that would create dramatic tension
2. Pick the most interesting talent
3. Outline a pivotal scene that reveals the talent
4. Brainstorm 3 supporting character types that could increase the impact of this discovery
```

## Reading the two side by side

Rewrite A can be checked against the finished story by counting words and looking for a supporting character, because quality guidelines determine what the output looks like. Rewrite B sets no length at all. Its lines direct the work that leads to the story, since process steps determine how Claude gets to its output.